**Q: With tool use in the Claude API, do I have to write routing logic that detects when a user's message needs a function call?**

No, Claude makes that decision. It weighs the user's request against each tool's description and determines when a call is warranted, so the `description` you write for a tool feeds directly into the choice. If a tool is described as "Get the current weather for a given location." and the user asks about the weather in San Francisco, Claude can match the two.

What Claude produces is a structured call. Who carries it out depends on the tool type. For client tools, your application runs the call. For server tools, Anthropic runs it. Your responsibility is describing tools and executing the client-side ones.